Zero data retention (ZDR) isn't guaranteed by a platform's eligibility mark on an end customer. Anthropic can decline it or withdraw it for a marked customer, and the workspace for ZDR traffic might keep serving that customer with no error. The platform therefore tracks `programs.efs.status` (`Programs.Efs.Status` in C# and Go) on a schedule. ZDR status appears there because the mark is shared with Enterprise Frontier Safeguards (EFS).